Picture a chat that returns 404 `Chat conversation not found` from Anthropic's Compliance API while a search of the Activity Feed turns up no `claude_chat_deleted` entry for it. These two observations do not contradict each other. One kind of removal leaves no such activity, so a list of deleted chats assembled purely from delete activities is incomplete. The removal in question is deletion by the organization's retention policy.